A unit test that needs a fixed answer from Claude can set that answer in advance. In Rust, enable the `test-util` feature of the beta `anthropic` crate, create the mock, enqueue the response, and pass the mock's client to the function being tested (`my_function` below is your own code). The mock type for these Claude API tests is `anthropic::transport::mock::MockHttpClient`.

```rust
let api = anthropic::transport::mock::MockHttpClient::new();
api.push_message(Message::mock("Hi"));
my_function(api.client()).await;
```